**Q: Why did generating workflow JSON directly prove hard for n8n's AI Workflow Builder?**

n8n's first approach had the model write a workflow's underlying JSON directly. Producing a complete workflow in one shot meant the model had to understand the full schema, every node definition and all connection logic at the same time. JP van Oosten, Engineering Manager of n8n's AI team, said it "turned out to be quite a big challenge for models." He pointed to how little of the format models had encountered: "These models haven't seen more than maybe 10,000 n8n workflows, compared to millions of TypeScript code files." His remarks appear in the Claude customer case study on n8n.